Jonas builds a research agent. In his logs the model fetched a server's instruction file through the general resource-reading tool, yet the workflow was never activated.

That outcome matches the illustrative host sketch in SEP-2640, the Model Context Protocol (MCP) Skills Extension (created 2026-04-23, status Final). There, a skill (a directory containing `SKILL.md`) is activated only through one host-provided tool, `read_skill`. A `read_resource` call on the same `SKILL.md` URI returns the content but does not load the skill. To activate it, the model has to call this tool with both required strings:

```json
{
  "name": "read_skill",
  "description": "Load a skill's SKILL.md into context.",
  "inputSchema": {
    "type": "object",
    "properties": {
      "server": {
        "type": "string",
        "description": "Name of the connected MCP server"
      },
      "uri": { "type": "string", "description": "The skill's SKILL.md URI" }
    },
    "required": ["server", "uri"]
  }
}
```

The sketch is a recommendation, and hosts may name and structure their tools differently.